**Q: If a DOI resolves to a real record, the reference must be genuine. So why does Scholar Sidekick bother with a separate verification tool?**

A DOI that resolves does not prove that the reference is genuine. According to the Scholar Sidekick listing in the Claude marketplace, the dominant fabrication pattern documented by Topaz et al. (Lancet 2026) was "real DOI + invented title." In such a reference the identifier is real, so it resolves normally, but the title attached to it was made up. The listing states that simple identifier resolution cannot catch this pattern.

Scholar Sidekick addresses the gap with `verifyCitation`, a single-citation check that compares the cited title with the resolved record at the cited identifier.